**Adding context at the moment a prompt is submitted**

To add extra context to prompts in an agent built with the Claude Agent SDK, attach a hook (a callback that runs on an agent event) to prompt submission. Be aware that submission includes turns Claude Code begins by itself as well as ordinary prompts. The event for this is `UserPromptSubmit`, and the Python SDK and the TypeScript SDK each support it.